Keeping Claude Code from writing outside your working directories takes two measures. Shell commands need sandboxing to limit where they write. The `Write`, `Edit`, and `NotebookEdit` tools can be stopped by a setting, under which Claude Code refuses their calls outside those directories except for some of its own files. That setting is `permissions.blockWritesOutsideWorkingDirectories`, available in v2.1.314 or later, and it leaves shell commands, MCP tools, and hook-run programs unrestricted.